**Comparison: Claude Academy's Org reports page and the Admin API**

An eligible Claude Enterprise organization has two ways to look at Claude Academy enrollment records. The Org reports page in Claude Academy came first. The Admin API route, announced in Anthropic's Claude changelog, was added later.

| | Org reports page | Admin API |
|---|---|---|
| Who or what reads | People with analytics access | The organization's own software |
| How | Seeing and downloading records | Calling `GET /v1/organizations/academy/enrollments` |
| What grants access | Analytics access | An Admin API key with the `read:academy` permission |

In content, the two routes overlap heavily. Anthropic describes the API's output as "nearly the same enrollment records" as those on the Org reports page. Through the API, an organization reads its current members' enrollments, status, and completion dates, and only for courses that count toward the organization.

The larger difference lies in who has to be present. The Org reports page is for people who view records and download them. The API key, which the organization's primary owner creates, has no expiry and belongs to no individual, and for that reason a system can fetch records while nobody is signed in.

Records from the API also show when each one last changed. That detail can reveal the point at which a member started a course or withdrew from it.